**A colleague told me Salesforce made its whole engineering org 18x faster with Claude. That sounds enormous. Is it right?**

No, the 18x figure refers to one project. Anthropic's Salesforce case study, originally published Oct 26 2026, reported that one Salesforce product team used a Claude-based rule framework to migrate 33 API endpoints in 13 days. The team had estimated that work at 231 person-days, and the case study described this API migration as 18x faster. The comparison is against the team's own estimate of the effort. For engineering more broadly, the study reported different numbers: a 79% rise in pull requests merged per developer and a 151% lift in effective output per developer.